**Questions and answers on Anthropic's claims for Claude in legal work**

*What role does Anthropic give Claude on a legal team?*
Its Claude for legal teams page puts it this way: "Claude handles the first pass on contracts, regulatory change, and renewals, so your team can spend its time on the decisions that need a lawyer." The initial review is assigned to Claude, and the decisions that need a lawyer remain with the team.

*What legal abilities does Anthropic say it tests?*
Three are named: contract review, citation accuracy, and long-document comprehension. Anthropic also states that its models meet high legal benchmarks.

*What does Anthropic offer for sensitive legal data?*
The page says Claude can run in sandboxed containers, with network controls, credential isolation, and audit logging built into the SDK. The SDK on that page is the Agent SDK, which, along with the API, is how Claude is embedded into a legal platform or product.

*Is there a record of what Claude changes in a document?*
In Claude for Microsoft 365, which works inside Word, Anthropic says Claude tracks every change for the audit trail. The next turn of a document that Claude drafts there is prepared for the lawyer's review.

*Is the Word audit trail the same feature as the SDK's audit logging?*
Anthropic lists them separately. Audit logging appears among the controls built into the SDK for sensitive data, while change tracking for the audit trail is described as part of Claude for Microsoft 365.